Suppose a task needs only one working endpoint out of several. Checking the rest after a success would be wasted work, so the Python code Claude writes can quit its loop at that moment:

```python
for endpoint in ["us-east", "eu-west", "apac"]:
    status = await check_health({"endpoint": endpoint})
    if status == "healthy":
        print(f"Found healthy endpoint: {endpoint}")
        break
```

Here `check_health` is your tool, invoked from code running in the code execution container, and `break` skips whatever endpoints remain. On the Claude API this pattern is called early termination, and it belongs to programmatic tool calling, which requires `code_execution_20260120` or a later tool version.